Memory for Claude Managed Agents first reached Go developers on 2026-04-23, with public beta status, through `anthropic-sdk-go` 1.38.0. A little over two months afterward, on 2026-07-02, the Go library gained a beta header for agent memory. That header is `agent-memory-2026-07-22`, and it was the single feature of Anthropic Go SDK release 1.56.0.